After every change Claude Code makes to his TypeScript storefront, Kwame runs the compiler by hand and pastes the errors back into the chat. Most are missing imports or mismatched types from the edit Claude just made.

He can drop that routine by installing the `typescript-lsp` code intelligence plugin, which links Claude Code to a TypeScript language server. Once Claude edits or writes a file the server handles, the server's errors and warnings go to Claude. A type error, missing import, or syntax error that Claude introduced becomes visible to it with no compiler run.

Kwame installs the binary in his shell:

```
npm install -g typescript-language-server typescript
```

He then installs the plugin at the Claude Code prompt:

```
/plugin install typescript-lsp@claude-plugins-official
```

The feedback covers only files the server handles, and it arrives in terminal sessions, not cloud sessions.